Oz is Warp's cloud agent orchestration platform. It lets users start cloud runs of popular coding agents, including the Warp Agent and Claude Code, directly from the terminal. Runs can also be triggered through first-party integrations with Slack, Linear and GitHub, or programmatically via API or SDK.